# Questions and answers on the Claude platform's beta Environments API

**Do I have to call Poll for Work and Acknowledge Work myself?**
No. `GET /v1/environments/{environment_id}/work/poll` and `POST /v1/environments/{environment_id}/work/{work_id}/ack` are used in orchestrating sessions with self-hosted sandbox environments, and the pre-built environment worker that the SDKs and CLI provide makes those calls automatically. Invoking them directly is unnecessary.

**How do I look at one work item?**
Send `GET /v1/environments/{environment_id}/work/{work_id}`. This endpoint, named Get Work Item, retrieves detailed information about the work item with that ID.

**What does `environment_create_disabled` mean?**
It is an HTTP 403 error saying that Anthropic has switched off environment creation for your organization. The environments that already exist still work.

**How is `environment_update_disabled` different?**
The status is also 403, but here the thing Anthropic has turned off for the organization is updating environments. Existing environments keep working as they are.

**Does either 403 mean that my environments have stopped working?**
It does not. One code blocks creating and the other blocks updating, and in both cases existing environments still work.

**What does `environment_not_found` indicate?**
This code has HTTP status 404. It means that the value of `settings.environment_id` names no Environment within your organization's reach, so that field is the one to check.